An engineer connecting an assistant to a cosmetics retailer's back office wants to know how it should record an edit to a promotion that is already running, and how it knows which promotion to touch. The marketing-campaigns skill of the merchant agent in Anthropic's commerce-agents repository names the tools for this.

Claude is told to use `stage_campaign` for three kinds of work: a new draft, a copy change and a budget move. Staging holds the change until a person approves it, as with every merchant write in the repository. When the change applies to an existing campaign, it uses an id that `get_campaign_performance` returned. That is the same tool the skill uses for a campaign's spend, revenue, return and status. For the running promotion, the id comes from that tool's results and the edit is then staged with `stage_campaign`.